**Web app and nightly job: one shared memory?**

*Hey folks. Our web app chats with Claude by day using the memory tool, and a separate nightly script starts its own Claude API conversation. What must the script do to see the notes saved during the day?*

Two things have to match. First, the script's request must include the same `tools` entry as the web app:

```json
{"type": "memory_20250818", "name": "memory"}
```

Second, the handler in the script, meaning the code that executes Claude's memory requests, must serve the same store that the web app's handler wrote to. The memory tool is client-side and the memory exists only in your application, so a handler pointed at a different directory or database serves a different memory. With both in place, the nightly conversation continues from the daytime notes.